January 6 is the date on which, according to Anthropic's Claude changelog, an animation capability switches on by default for some organizations on Claude's Enterprise plan. The organizations affected are eligible ones that haven't chosen a setting for it. The capability in question is Claude Motion, which turns a user's charts, text, shapes, and images into animations that Claude writes as code.